Before recommending anything to the agents at his real estate office, Kwame likes to know how finished it is. One agent has asked about checking her calls and texts from inside Claude, and he wants to set her expectations correctly.

The RingCentral Phone plugin for Claude is a beta. Its Claude marketplace listing calls the beta "an early step toward bringing RingCentral communications into the AI tools people use every day" and says that "the experience will continue to improve with feedback." Kwame can tell the agent that the plugin is offered for her personal RingCentral communications, that it is at the beta stage by the listing's own description, and that feedback is what the listing ties further improvement to.